**Q: Changing user status in Zoom Contact Center: which endpoint for one user, and which for many?**

Both are PATCH requests in the Zoom Contact Center API, and the difference is whether the path contains a user ID:

```
PATCH /contact_center/users/{userId}/status
PATCH /contact_center/users/status
```

The first updates one user's status, and its operation ID is `Updateauser'sstatus`, apostrophe included. The second batch updates the status of several users, under the operation ID `Batchupdateuserstatus`. Both appear under the Users tag in the endpoint inventory of the Zoom plugin in Anthropic's knowledge-work-plugins repository, and both are relative to the base URL `https://api.zoom.us/v2`.